**Q: I've been keeping my nano-banana-2 edits in QuickDesign to around five reference photos because I figured more would get ignored. Is that about right?**

That matches the guidance in the QuickDesign skill. For multi-reference image edits with `quickdesign image generate --model nano-banana-2`, it says that up to about 5 references is well supported. Past that point, according to the skill, nano-banana-2 starts dropping the subtle ones. The figure is given as approximate, and the problem described is the model losing references. If you have more photos than that, the advice is to pick the most informative angles. For a shoe, front, top and insole detail shots each carry information that the others don't.